**I'd rather not maintain two code paths. After one test of Claude Haiku 5.5 with a changed system prompt, can I keep only the branch that fired?**

Not while `prefix_mismatch_behavior` stays unset. On Claude Haiku 5.5, a request whose thinking fails the prefix check (because `system`, `tools`, or an earlier message changed) can get a 400 error or no error, and one test promises nothing about later requests. Your code should catch the 400 and also watch for failing blocks that reached Claude, reported as `thinking_mismatch_allowed` entries in `input_transformations` under the `thinking-binding-controls-2026-08-01` beta header.

There are two ways to get a single result from the Claude API. Make the integration append-only so that your code doesn't cause failures, or set `thinking.block_binding.prefix_mismatch_behavior` on every request, where `"error"` turns each failure into a 400.